**Practice calls that resemble real ones**

Darnell trains new hires on a sales team. His rehearsal scripts were written from memory, and the newcomers report that real prospects push back in ways the scripts never covered.

If Claude has already built battlecards (per-competitor sales reference sheets) from the team's lost deals, the same conversation can produce training material. Claude uses the competitive intelligence to create realistic role-play scenarios for new sales team members, pulling from actual objections in the loss data. Darnell continues the conversation with a follow-up prompt:

```
Create three realistic sales call scenarios using actual objections from our BackupPro losses. Include the objection, our response, and likely follow-up questions.
```

BackupPro is the competitor in this example. Each scenario gives a trainee the objection to face, the team's response to rehearse, and the questions a prospect is likely to ask next.